**Telling Versus Showing: Specific Instructions Compared with Examples**

In Anthropic's account, prompt engineering at its simplest is modifying the query passed to a large language model, often by placing information before the actual request, and the secret is knowing which information is right to share. Anthropic's article "Best practices for prompt engineering for 2026" (November 10, 2025) describes two ways to add it: stating requirements and demonstrating them.

| | Being specific | Using examples |
|---|---|---|
| Method | Structure instructions with explicit guidelines and requirements | Show a sample, called one-shot prompting with one example and few-shot prompting with more |
| What goes in | Clear constraints (word count, format, timeline); relevant context (audience, goal); desired output structure (table, list, paragraph); requirements or restrictions (dietary needs, budget limits, technical constraints) | A demonstration of the wanted format, tone or style |
| How much | The more specific, the better the results | One example at first, with more only if the output still doesn't match |

The article illustrates specificity by replacing "Create a meal plan for a Mediterranean diet" with "Design a Mediterranean diet meal plan for pre-diabetic management. 1,800 calories daily, emphasis on low glycemic foods. List breakfast, lunch, dinner, and one snack with complete nutritional breakdowns."

Examples are conditional, and Anthropic says they aren't always necessary. They suit formats that are easier to show than describe, a required tone or style, tasks with subtle patterns or conventions, and cases where simple instructions haven't produced consistent results.

They also carry a warning. The article noted that Claude 4.x and similar advanced models pay very close attention to details in examples. An example should therefore align with the behaviors to be encouraged and minimize any patterns to be avoided.